Priya manages a platform team that has just added @Claude to Slack, and she wants an order of adoption so nobody tries everything at once. The README for claude-tag-oncall, an oncall plugin in the anthropics/claude-tag-plugins repository on GitHub, suggests a rollout in five steps. First, set up oncall with `oncall-init` in the team's monitoring channel, the standing channel where its alerts land. Second, start with the rotation handoff, which the README calls low risk. Third, ask for sitreps (short situation reports) during real incidents. Fourth, use `incident-investigate` on real incidents and alerts with a person working alongside. Fifth, add a periodic self-review routine so corrections reach the oncall memory, the shared notes every channel reuses, through a person, plus any other sweeps the team wants. Priya begins step one by typing "@Claude set up oncall".